**`client.beta.organization.api_keys` (Anthropic Python SDK, beta)**

`client.beta.organization.api_keys` is the beta resource for an organization's API keys, and it has three methods. `retrieve(api_key_id)` sends GET /v1/organizations/api_keys/{api_key_id}, and `update(api_key_id, **params)` sends POST to that same path; both return a `BetaAPIKey`. `list(**params)` sends GET /v1/organizations/api_keys and returns `SyncPage[BetaAPIKey]`. The resource has no `create` method and no `delete` method.

```python
# client is an Anthropic Python SDK client; params holds the request parameters
key = client.beta.organization.api_keys.retrieve(api_key_id)
key = client.beta.organization.api_keys.update(api_key_id, **params)
keys = client.beta.organization.api_keys.list(**params)
```